A moving company's estimate agent on Claude Fable 5.2 was patched to stop trimming old inventory lookups. Its share of passing requests improved, but the week's chats also happened to be shorter, so nobody trusts the number.

The unit is wrong for this check. Preserved thinking on Claude Fable 5.2 keeps a replayed `thinking` block valid only while the conversation before it matches the block's `signature`. It is measured in conversations that keep their reasoning, not in requests that pass. One edit invalidates all later blocks, and a stale block fails on every Claude API request that replays it, so request totals overstate the damage.

For each conversation, the team should record two things: whether it broke, and at which turn. Comparing those per-conversation counts before and after the patch shows whether the fix worked.